**Answering other teams' process questions from marketing's docs**

Other teams often ask marketing who signs off on logo use, who owns customer stories, or whether an event sponsorship is allowed. If those answers are written down in docs that the Slack channel is connected to, Claude can read them and respond directly in the requester's thread. The docs can live in a tool like Notion, Confluence or Google Drive. Claude Tag, the product that lets people tag `@Claude` in Slack, groups links to these tools under the knowledge and docs connection type.